An analyst-turned-developer shows sales figures inside Claude and wants each region's numbers in its own tile, set apart from the rest of the panel. She isn't sure which fill, outline and corner shape would match Claude's look.

Her panel is an MCP App, an interactive interface within a Claude conversation, and the host client automatically passes it style tokens as CSS custom properties. The card example in Claude's design guidelines for MCP Apps combines four of them:

```css
.card {
  background: var(--color-background-secondary);
  border-color: var(--color-border-primary);
  border-width: var(--border-width-regular);
  border-radius: var(--border-radius-md);
}
```

The secondary background is `#F5F4ED` in light mode and `#262624` in dark mode, switching automatically. The border width resolves to `0.5px` and the corner radius to `8px`. She applies the `card` class to every regional tile.